**Q: So my session has been grading its work for a while, and I honestly can't tell if it's still going or has hung. Is there any sign of life to watch for?**

There is. In Claude Managed Agents on Amazon Bedrock (beta), an outcome evaluation cycle, in which a grader checks the deliverables against a rubric, is marked by two events. `span.outcome_evaluation_start` is emitted when the cycle begins, and `span.outcome_evaluation_end` is emitted when it completes, carrying the verdict and aggregate token usage.

Between those two, the session emits a periodic heartbeat, the `BetaManagedAgentsSpanOutcomeEvaluationOngoingEvent`. Its purpose is to distinguish an evaluation that is actively running from one that is stuck. While heartbeats keep arriving after the start event, the evaluation is in progress.